**Q: My Claude API cost plan leaves the messages alone. It only shortens the `system` prompt and drops some unused `tools`. Any extra check needed?**

Yes. Anthropic's Preserved thinking page is required reading whenever a cost-optimization plan includes a lever that edits conversation history, `system`, or `tools`, so your plan triggers it twice even with the messages untouched. That page governs which history edits are valid. Should you later add a client-side prune of earlier turns, two more warnings apply: on models that run the preserved-thinking check, such an edit invalidates later thinking, and every edit breaks the prompt cache from that point. The prune recipes in the cost guide and the cost-optimization cookbook don't account for preserved thinking, so follow the Preserved thinking page over them.